**GoLand pops up "Cannot launch Claude Code". What's wrong?**

That notification comes from the Claude Code JetBrains plugin, and it appears when the `claude` command isn't on your PATH. The plugin depends on the separately installed Claude Code CLI, so there are two cases to check.

If you never installed the CLI, install it by following the Claude Code quickstart.

If the CLI is installed but sits in a location the IDE can't find, tell the plugin where it is. Open **Settings → Tools → Claude Code [Beta]** and enter the full path in the **Claude command** field, for example:

```text
/usr/local/bin/claude
```

Replace that path with the actual location of `claude` on your machine. The same fix applies in IntelliJ IDEA, PyCharm and the other supported JetBrains IDEs.